**MEL at Prosper Global: a research design finished with Claude**

MEL stands for monitoring, evaluation, and learning, one area of work at the global humanitarian organization Prosper Global. According to the Claude customer story on Prosper Global, a research design on the MEL side had been estimated at roughly 280 person-hours and was completed in about 20 with Claude. The story offers this result as an example of gains that went beyond the team handling community feedback.